One container image for a ferry operator's timetable assistant runs on laptops, in staging and in production. The code deliberately contains no Claude login, so each location provides its own. A new hire wants to predict which one wins where several are present.

With no credential passed in code, the SDKs for Claude API version `2026-10-21` take the first match in a fixed order. It applies to the C# v13 client, the Go v2 client and `fromEnv()` in Java v3:

1. `ANTHROPIC_API_KEY`
2. `ANTHROPIC_AUTH_TOKEN`
3. `ANTHROPIC_PROFILE`
4. the workload identity federation variables
5. the active profile on disk

A leftover `ANTHROPIC_API_KEY` thus beats everything below it, and federation variables beat the active profile. To select a profile ahead of federation, name it in `ANTHROPIC_PROFILE` and leave the first two variables unset. For Go, the order is the same as in v1.